The head of enablement at an engineering firm wants to see whether staff are building charts, small tools and documents as Claude artifacts after last month's workshop. So far she has relied on people posting links in a team channel.

A developer can count them through the Compliance API instead. `GET /v1/compliance/activities` returns a `claude_artifact_created` activity (`ClaudeArtifactCreated`) recording that an artifact was created.

```
GET /v1/compliance/activities?activity_types[]=claude_artifact_created
```

The `claude_artifact_id` field holds the tagged ID of the new artifact, for example "claude_artifact_01HX...". Records also include an `actor` and the optional `created_at`, `organization_id` and `organization_uuid`. Publishing a version is recorded under a different type, `claude_artifact_published`. Because a page can hold fewer than `limit` activities while `has_more` is `true`, the developer keeps paging until `has_more` is `false`.